**We pull Claude session transcripts quarterly. The organization has HIPAA readiness enabled. Is that schedule fine for local sessions?**

It's too slow. In a Claude Enterprise organization with HIPAA readiness enabled, captured local session content is stored for 30 days, so a quarterly pull from the Compliance API would run after the storage period has ended for much of the quarter's content.

The set of products shrinks as well. In those organizations the local session endpoints (`/v1/compliance/apps/sessions/local`), which cover sessions on users' machines, return Cowork and Claude Code sessions only. Local sessions from every other product are omitted, including Claude Science, Claude in Chrome, Claude for Microsoft 365, and the add-ins for Google Docs, Google Sheets, and Google Slides.